**Q: I'm new to running payroll and I've never written down an overtime policy. Will the payroll-prep skill just pick one without telling me?**

It will apply a default, and it will tell you that it did. The payroll-prep skill, part of Anthropic's small-business plugin, directs Claude to use the overtime rule the owner has stated. If you haven't stated one, Claude is to use the plain weekly-overtime default and say which rule it applied. The skill's reasoning is that overtime rules differ from state to state and depend on how the business classifies its people, and a mistake there underpays someone. If a particular rule applies to your business, give it to Claude and it will use that one.